**Why a timestamp is a poor OAuth state**

An attacker can predict a value built from the current time, such as `Date.now().toString()`, which makes it the wrong choice for the OAuth `state` parameter used against Cross-Site Request Forgery (CSRF). The state should be cryptographically random instead, as in this line:

```javascript
const state = crypto.randomBytes(16).toString('hex');
```

The contrast between a predictable state and a random one is the second common mistake covered in `skills/oauth/concepts/state-parameter.md`, a page of the partner-built Zoom plugin for Claude.